**Passing polled items to `EnvironmentWorker`**

One way to serve a self-hosted environment in Claude Managed Agents (beta) is to claim work items with the SDK work poller and pass each one to `EnvironmentWorker`, the helper that handles setup and tool runs. The method for a claimed item, `handle_item()` in Python, `handleItem()` in TypeScript and `HandleItem()` in Go, already posts the item's stop signal. The poller would post a stop by default too, so switch that off in this arrangement: `auto_stop` is `False` in Python, `autoStop` is `false` in TypeScript, and `AutoStop` is `param.NewOpt(false)` in Go.